**Existing Team plan, want the research pricing. First step?**

Get verified. Start by completing the application flow at claude.ai/labs-verification/attestation, which checks whether you're eligible for the Claude Team plan for scientists, the discounted Team subscription for academic and nonprofit research groups. That step comes before any change to your existing Claude Team plan, because the discounted pricing can be applied only once verification is complete. The program is meant for principal investigators or equivalent at accredited universities and nonprofit research institutes in the natural sciences, mathematics, computer science, engineering, and related fields. For-profit companies, contract research organizations, and industry R&D teams should look at the standard Team and Enterprise plans instead.